A travel search agent checks fares from thirty airlines at once, issuing thirty tool calls in a single turn. Its developer has heard that too many new blocks can break reuse of the cached conversation, and is about to split the lookups into small groups.

On the Claude API that split is unnecessary. Prompt caching lets each breakpoint (a `cache_control` marker) look back at most 20 positions for an earlier cache entry, but positions are not always single blocks. A run of consecutive `tool_use` blocks, which carry the tool calls, counts as one position. A run of consecutive `tool_result` blocks, which carry the answers, also counts as one. Thirty parallel fare lookups and their thirty results therefore take two positions, and the previous request's entry stays inside the window. Long sequential tool loops are different and can still exceed it.